**The customer issuer URL as the starting point for signing keys**

The customer issuer URL is the Anthropic URL that identifies an organization running agents in Claude Managed Agents. It also leads to the keys that verify workload authorization grants, the JWTs sent to your token endpoint (beta, available by request). Your authorization server reads `/.well-known/openid-configuration` under that URL, confirms that the document's `issuer` is the same URL, and downloads the keys at `jwks_uri`. None of this should begin until the grant's `iss` claim has matched a customer issuer that you stored earlier.